`{"type": "agent_with_overrides", "id": agent.id, ...}` is the `agent` value that starts a Claude Managed Agents session from an existing agent while replacing parts of its configuration for that session only. No new agent version is created. Five fields can be overridden: `model`, `system`, `tools`, `mcp_servers` and `skills`. Typical uses are trying another model or granting one extra tool. A Python example that changes only the model:

```python
session = client.beta.sessions.create(
    agent={
        "type": "agent_with_overrides",
        "id": agent.id,
        "model": "claude-opus-5-6",
    },
    environment_id=environment_id,
)
```

Each supplied value replaces the agent's value in full, and omitted fields are inherited.